A school timetable tool still runs on Claude Haiku 4.5 (`claude-haiku-4-5-20251001`). Its developer wants the model to reason through room clashes and plans to copy the `thinking: {"type": "adaptive"}` setting from a newer project.

That mode isn't supported on this model. On the Claude API, Claude Haiku 4.5 has thinking off by default and supports manual extended thinking only. This legacy mechanism sets a target number of thinking tokens in the Messages API request:

```json
{
  "model": "claude-haiku-4-5-20251001",
  "max_tokens": 16000,
  "thinking": {"type": "enabled", "budget_tokens": 8000}
}
```

Two other models share these traits: off by default, manual extended thinking only. One is Claude Opus 4.5 (`claude-opus-4-5-20251101`), which is deprecated on Anthropic-operated platforms. The other is Claude Sonnet 4.5, which is retired except on Amazon Bedrock (`bedrock-runtime`). All three think only when the request sets `thinking`.